When a request to rename External Storage fails, reading `error.details.error_code` in the response body shows whether one of the endpoint's own codes applies. On the Claude API's beta Update External Storage endpoint, an HTTP 400 response can carry `invalid_storage_arn`, and an HTTP 403 response can carry `sandbox_egress_restricted`. Error handling should cover more than these two, since the general HTTP errors that any method can return are possible as well.